**My vector database docs talk about "cosine distance." Same thing as cosine similarity? Higher is better?**

They are related, but the scale is flipped. Cosine similarity is the cosine of the angle between two embedding vectors, and higher values mean more similar. Cosine distance, a term that often appears in vector database documentation, is calculated as:

```
cosine distance = 1 - cosine similarity
```

With cosine distance, smaller numbers mean more similar:

- 0.0 is very similar.
- 1.0 is perpendicular.
- 2.0 is completely opposite.

If you build a retrieval-augmented generation (RAG) pipeline for Claude and your database reports cosine distance, the most relevant chunk for the user's query is the one with the lowest value, not the highest.